A user who saved a candidate list earlier may want to know what is different now: whether anyone on it has moved, whether anyone has been promoted, or simply what has changed. The same user may ask for the list to be refreshed or updated. In the Lusha Talent Sourcing plugin from the Claude marketplace, those requests are the stated use of the skill that reports changes on a saved candidate list and works that list, which is called keep-a-list-live.